Two colleagues at a game studio have different needs on the same morning. Hana simply wants the newest Claude Code. Felipe wants a fresh copy of the program on his laptop, at the same version number as the rest of his build team.

Hana runs the command that updates Claude Code to the latest version:

```bash
claude update
```

Felipe needs `claude install [version]`, which installs or reinstalls the Claude Code native binary. It accepts a specific version number like `2.1.118`, or one of the words `stable` or `latest`:

```bash
claude install 2.1.118
claude install stable
```

So `claude update` moves an installation to the latest version, while `claude install` is the command for putting the native binary in place again or choosing which version to get.